Keywords from outside the JSON Schema standard mostly cause a 400 error when Claude Sonnet 5.6 receives them in structured outputs or in strict tools (tools marked `strict: true`). Strip them out, keeping in mind that altering a tool's schema in a live conversation is an edit, and edits to earlier turns return errors by default. One keyword needs a rewrite instead of plain deletion. An integer that may be null becomes:

```json
{ "anyOf": [{ "type": "integer" }, { "type": "null" }] }
```

This form stands in for `nullable`.